The agent resource in Claude Managed Agents (beta) is created once and then reused. It holds a configuration of model, system prompt, tools, MCP servers and skills, and it has an ID such as `agent_01HqR2k7vXbZ9mNpL3wYcT8f`. Each time you start a session, you reference the agent by that ID. Agents are versioned, and they are easier to manage across many sessions.